**Incident review: a nightly report agent was pointed at the wrong paths**

*System.* A retailer runs a nightly job on Claude Managed Agents (beta, header `managed-agents-2026-04-01`) through the Claude API and the Python SDK. The job uploads files with the Files API and mounts them in the session's sandbox by listing them under `resources`:

```python
resources = [
    {"type": "file", "file_id": sales.id, "mount_path": "/sales.csv"},
    {"type": "file", "file_id": targets.id},
]
```

Here `sales` and `targets` are the objects that `client.files.upload()` returned.

*What happened.* The task instructions named `/sales.csv` and `/targets.json` as inputs and asked for the report at `/tmp/report.md`. Neither input existed at those locations, and the team found no report when it listed the session's files.

*Cause 1.* The team read `mount_path` as a location on the sandbox's root filesystem. The value is actually rooted under the session's uploads directory, so `/sales.csv` put the file at `/mnt/session/uploads/sales.csv`.

*Cause 2.* The second entry had no `mount_path`. The API allows that because the field is optional, but the file then lands at `/mnt/session/uploads/<file_id>`, named after its ID. Nothing called `targets.json` was ever in the sandbox.

*Cause 3.* The report was requested in the wrong directory. The place to write files for retrieval is `/mnt/session/outputs/`, whose agent-written contents the Files API exposes for listing and download, scoped to that session.

*Fixes.* The second entry gained `"mount_path": "/targets.json"`. The instructions now name `/mnt/session/uploads/sales.csv`, `/mnt/session/uploads/targets.json` and `/mnt/session/outputs/report.md`. The collector filters `client.beta.files.list()` by `scope_id`, passes the beta header in `betas`, and lists again after a short delay when the report is missing, since outputs sometimes appear a few seconds after the session goes idle.

This flow does not describe Amazon Bedrock, where sessions get files without the Files API.